**Are the runner's parameters fixed once it starts?**

*Veteran of hand-rolled loops here. I kept mine because I sometimes need a larger output limit halfway through a run, and I want a hard ceiling on turns. Can the Claude SDK tool runner do either?*

Both are covered. The tool runner (beta, in the Python, TypeScript, Java, Go, Ruby, PHP and C# SDKs) supports per-turn retries and parameter changes, so when a turn comes back truncated you can raise `max_tokens` and re-run that turn. For the ceiling, `max_iterations` bounds the whole loop. One caveat applies in Ruby: turns in which you take over by sending messages yourself with `runner.feed_messages` are not counted by `max_iterations`, so count those in your own code.